**No-change controls and stochastic builds**

The no-change control in eval hill-climbing is a run without the candidate change, used as the comparison point for a round of improving a Claude-powered app. It carries an extra requirement when a stochastic build, meaning a build step whose output varies between runs, sits between the lever being changed and the eval score. In that setup the control must re-run the build itself. Re-running only the scorer on an already built artifact is not sufficient.